**I've got an Intel Mac and a Windows desktop. Will either one run the tool that creates environment keys for self-hosted Claude Managed Agents?**

Neither is among the supported platforms. The tool is the admin CLI, `cma-server-admin`, which creates environments and their environment keys. It runs on Linux, for both x86-64 and Arm, and on macOS with Apple silicon. Use a Linux machine or an Apple silicon Mac for this job.

The environment key that it produces is the credential held by workers that poll the server. It authenticates one environment's work queue and that environment's sessions. The admin CLI itself holds the server API key, which authenticates requests to your server.